While testing a plant's reporting, an IT administrator notices that some records claim to have been created next week. He asks whether that matters, since plenty of orders have delivery dates next week too.

The data-consolidate skill in Claude for Manufacturing separates the two. A created, last-modified or transaction date later than the run time is a critical freshness finding. It means the source's clock is ahead or its data was seeded with future dates, and either way none of its `as_of` values can be trusted.

Claude reports this in the banner, by source, with the latest such timestamp. It gives no "data as of" or age for that source and does not use its dates to set a window. The rows stay, flagged `future_timestamp`.

A future due, promised or delivery date is a commitment and is not this finding.